**Is `json.Marshal` trustworthy on the Anthropic Go SDK's request types? And is decoding back into them just as reliable?**

Marshaling is reliable, and decoding isn't fully so. Types with `Param` in their names, such as `MessageNewParams` and `ToolUnionParam`, marshal correctly to JSON, so `json.Marshal` is fine for storing or forwarding a request. They're designed for outgoing requests only, though. Unmarshal JSON into one, marshal it again, and values can go missing with no error. The losses include:

- keys the struct doesn't define
- unknown variants of most unions
- explicit nulls on fields that aren't a `param.Opt[T]`

To avoid the loss, attach the raw JSON with `param.SetJSON` (SDK v1.20.0 or later). Call `UnmarshalJSON` first if you need readable fields, except on values that are themselves unions.